**Worked example: mapping a read-only Zoom admin tool to classic scopes**

A developer is building an internal viewer for a Zoom account and matches each screen to a classic OAuth scope, using the scope reference in the Zoom plugin for Claude (`skills/oauth/references/classic-scopes.md` in anthropics/knowledge-work-plugins).

1. The groups screen shows every group with its members, admins and channels. `group:read:admin` fits. Its eight APIs list groups, get a group, list group members, list group admins, list group channels, get a group's settings, get locked settings and get a group's webinar registration settings.

2. The chat directory screen shows Zoom Team Chat Groups, called IM directory groups in the API names. `imgroup:read:admin` lists them, retrieves one and lists its members. The viewer has no use for `imgroup:write:admin`, which adds creating, updating and deleting groups and adding and deleting members, or for `imgroup:master`, which offers those same eight APIs for a sub account's groups.

3. The contact groups screen lists contact groups and their members, both covered by `contact_group:read:admin`. A detail view built on "Get a contact group" would change the plan, because that API appears under `contact_group:write:admin`, the scope that also creates, updates and deletes contact groups and adds or removes members. The developer keeps to the two listings.

4. The mail screen displays threads and labels. Both `mail:read` and `mail:read:admin` include them, since the two scopes list the same 16 APIs: list and get calls for emails, email threads, drafts, labels, email filters and delegates, plus an email attachment, the mailbox profile, the vacation response setting and the mailbox's event history.